**Q: When does my Claude plugin need a connector? And who runs the server behind it?**

Add an MCP connector when Claude has to read from your product or data, or take actions in it. The connector is the piece of a Claude plugin that gives Claude that access, and it points at a remote MCP server. You build that server and you host it yourself. If the tools on the server act on the user's own account, the server also needs OAuth sign-in. A project tracker whose tools update the signed-in person's tasks, for example, would use a connector backed by your hosted server with OAuth.